To see how faithfully an AI reports what a regulation says, a business owner can choose one important item from its summary, perhaps a threshold, a fee or a deadline, and have the AI find where that item originally came from. The owner checks that origin directly and measures the AI's account against it. Claude Academy's AI Fluency for Small Businesses course offers this test as the stretch goal of its policy and legislation tracking exercise.